**Setting up isolated workspaces without doing it by hand**

Preparing a workspace for each parallel coding task can sound complicated: a project copy has to be made, untracked dependencies linked in and an editor opened. Claude Code can take over all of it from one prompt. Ask it to put a new Git worktree (a full copy of the project on its own branch) in a folder such as `.trees`, halting if one with that name is already present. Have it symlink whatever Git does not track, `.venv` for example, and open a fresh VS Code window there using `code`.